**Asking Claude for high-impact animation**

A single well-orchestrated page load, in which elements appear in staggered reveals timed with `animation-delay`, creates more delight than micro-interactions scattered across a page. Developers prompting Claude Opus 4.5 or Claude Opus 4.6 for a frontend can ask the model to concentrate on such high-impact moments. They can also name the tooling: CSS-only solutions take priority for HTML, and React work uses the Motion library if it is available. This guidance is the Motion item of Anthropic's sample system prompt snippet in `<frontend_aesthetics>` tags.